Three kinds of work are in flight at a landscaping firm that plans to put its quoting agents back on last week's database: site plans in new sessions, finished quote files, and an agent halfway through emailing a customer by tool call. The firm uses self-hosted Claude Managed Agents, and a database restore touches each kind differently.

The site plans sit in `/workspace`. Sessions created since the backup lose their `/workspace` files unless the team copies those files.

The quote files are Files API outputs. Any written after the backup are lost, so the team should download the ones it needs while the new release is still running.

The email belongs to a turn. Unfinished turns run again after a restore, so their tool calls can repeat, and a customer could receive the same message twice.